**The largest message a Sandbox Runtime decider must read**

44,739,302 bytes, roughly 42.7 MiB, is the biggest message a decider process can receive from Anthropic Sandbox Runtime's proxy. It arises when a full 32 MiB request body is base64-encoded into one `body` message. Every other message type stays at or under 1 MiB. A reader finds message boundaries from a 4-byte big-endian length prefix, reads that exact number of bytes as a single UTF-8 JSON object, and checks `t` for the message name. This framing is version 1 of the `srt-proxy` decider protocol.